# Checklist: moving Console-built WIF configuration into infrastructure as code

Teams often start Workload Identity Federation (WIF) with the **Connect workload** wizard in the Claude Console and later want the setup in version control. The Python snippets here use the Admin API with an `org:admin` OAuth token.

**List what exists, then import it instead of recreating it.** A federation rule binds an issuer (an OIDC identity provider) to a service account.

```python
import anthropic

client = anthropic.Anthropic()

for rule in client.organization.federation.rules.list():
    print(f"{rule.id}: {rule.name}")
```

Adding `issuer_id="fdis_..."` narrows the result to one issuer. The raw response is `{"data": [...], "next_page": "..."}`, and the `for` loop pulls later pages as needed. Tooling in other languages gets the same behavior from `for await` (TypeScript), `ListAutoPaging()` (Go), `autoPager()` (Java), `Paginate()` (C#), `pagingEachItem()` (PHP), `auto_paging_each` (Ruby) and `auto_pager()` (Rust), or from the `ant` CLI.

**Check for shared issuers.** If an issuer backs a rule scoped outside `workspace:developer` and `workspace:inference`, such as `org:admin` or `workspace:manage_tunnels`, OAuth callers cannot update it. Consider a dedicated issuer for the bootstrap rule, the one that grants your automation its access.

**Create new rules from code.** This one covers GitHub Actions deploys from main:

```python
client.organization.federation.rules.create(
    name="gha-deploy",
    issuer_id="fdis_01ABCDEFabcdef0123456789XY",
    match={
        "subject_prefix": "repo:my-org/my-repo:ref:refs/heads/main",
        "claims": {"repository_owner": "my-org"},
    },
    target={
        "type": "service_account",
        "service_account_id": "svac_01ABCDEFabcdef0123456789XY",
    },
    workspace_id="wrkspc_01JwQvzr7rXLA5AGx3HKfFUJ",
    oauth_scope="workspace:developer",
    token_lifetime_seconds=600,
)
```

**Map removal to archiving.** `client.organization.federation.rules.archive("fdrl_...")` returns the rule with its `archived_at` value.